Fine-grained tool streaming holds stable status on each platform that supports it. The feature sends tool input to the client without server-side buffering or JSON validation, and it is offered on these seven:

1. Claude API
2. Amazon Bedrock
3. Amazon Bedrock (bedrock-runtime)
4. Claude Platform on AWS
5. Claude Models on Google Cloud (Anthropic managed)
6. Claude Models on Google Cloud (Google managed)
7. Microsoft Foundry